# When a vendor's app charges your Claude organization

Most descriptions of Linked billing take the vendor's side. This one is for the administrator whose organization gets charged. Linked billing is a beta feature of Claude Platform OAuth: another company registers an OAuth app, someone with the Admin or Billing role in your Claude organization approves it, and the vendor can then bill Claude API requests to you.

**Whose balance matters.** The account that must be able to pay is always that of the organization being billed. With another company's app billing you, that is your own organization. If you also run an app and bill your customers, it is each customer's organization.

**What can cover the charge.** Credit bought in the Claude Console for your organization works. If you have invoiced billing, the usage is invoiced. Some promotional credits from Anthropic can't pay, among them the monthly API credits included with Claude Max, Ultra, and Team plans. Credits from Anthropic's partner, VC, and startup programs aren't eligible either.

**What the vendor sees when you can't pay.** If nothing on your account can cover a request, the Claude API can refuse it with a 402, documented under `linked_organization_spend_limit_reached`. That response doesn't say whether credit was missing or a spend limit was reached. A vendor therefore may not be able to name the cause from the response, and you should check both your eligible credit and your limits.

**Where to take questions.** Anthropic gives you the approval page and the Linked platforms page in your Claude Console, and nothing more for that app. The vendor, which accepted the Linked Billing Beta Terms when it created the app, supports everything else, including the Claude usage charged to you.